A partner at a small investment firm, Amara, wants an overview before a weekly meeting: which shared document areas exist, who has visited, what has happened in them, and how permissions are set.

Among the tools listed for the DocSend connector, which connects Dropbox DocSend to Claude, six relate to listing, permissions, engagement, and contacts:

```
list_spaces
list_space_events
list_visits
list_space_permissions
set_space_permission_visibility
search_contacts
```

As the names indicate, `list_spaces` lists DocSend Spaces, while `list_space_events` and `list_visits` cover events and visits. `list_space_permissions` and `set_space_permission_visibility` deal with permissions, and `search_contacts` searches contacts.

Amara can ask her questions in natural language, since the connector is meant for analyzing engagement and taking action that way. It lets Claude work with her authorized Spaces, permissions, and engagement data while respecting the access controls she already has.